A new hire at a game studio pastes the team's setup snippet into his shell and launches the Claude Code CLI. It opens normally, but the first thing he types ends in one connection error after another. He suspects the office network and switches to a phone hotspot, which changes nothing.

When Claude Code runs through Microsoft Foundry and requests fail with repeated connection errors on the first prompt, the thing to check is `ANTHROPIC_FOUNDRY_RESOURCE`. This environment variable must hold the actual name of the Foundry resource, and a pasted snippet may still contain placeholder text. The trouble appears at the first prompt because that is when Claude Code connects to the Azure resource.

He runs `/status` inside Claude Code, which shows `Microsoft Foundry` along with the configured resource name or base URL. The name is a placeholder, so he sets the variable to the real resource name.